**Do policy keys change with how a Claude Code policy is delivered?**

For the most part they don't. A key written for `settings.json` is the same key whichever route brings an organization's policy to a machine; only a small set is bound to specific sources, something each settings reference entry marks on its Scope line. The routes number four: an `HKCU` value in the Windows registry, a `managed-settings.json` file, an MDM or OS-level policy, and server-managed settings. Together these are the ways to deliver Claude Code managed settings.